The leading indicator for the requirements and design play in Claude Academy's AI-native SDLC playbook is a duration. It measures the elapsed time between the commit of intent.md, the request file, and the commit of spec.md, the spec Claude produces from it, for the same change. Two Git timestamps supply the figure. The team compares it with the length of the old requirements-plus-design cycle.